**Giving a colleague admin access before lunch**

Tomás is leaving for a two-week field inspection and needs Grace to handle account requests while he is away. She has no admin access yet, and he expects to file a ticket and wait a day.

In Claude for Government, an organization owner can do it directly. On the **Users** page of the organization admin portal, Tomás finds Grace's card and switches the **Role** dropdown from User to Owner. The change applies immediately. Grace only has to refresh, and she can open the admin portal to manage users, seats and settings. The promotion changes what she can do in the portal but leaves her Claude models and usage alone, since her seat tier controls those.